**A locked block entry in Claude Tag may have more than one explanation**

Two entries in a Claude Tag Bundle can both show `action` as `{"type": "block"}` and `read_only` as `true` for different reasons. A report built on the Claude Tag API (beta, Claude Enterprise organizations only) can't separate out the ones that need sign-off, because no field flags them. They refuse matching requests like other block entries, and the API can't update or delete them. The hidden cause in those cases is an approval requirement.